Can an application on Claude Models on Google Cloud (Anthropic managed) have Claude run code in a sandbox? It can, and so can applications on Microsoft Foundry (hosted on Anthropic), Claude Platform on AWS and the Claude API. On all four, the Messages API lists the code execution tool as available for all models. Model choice still matters in one case, since programmatic tool calling and REPL state persistence aren't available on Claude Haiku 4.5.